**Q: What does the finished report from `/analyze-swap-curve` look like, and what will I see first?**

The top of the output is a curve shape summary with the key metrics, namely 2s10s (the slope between the 2-year and 10-year points) and the butterfly. Detailed tables come next, and a trade idea section follows them. Across the report, this command from the LSEG Financial Analytics Plugin presents four things: a swap curve table with the government overlay, the curve metrics, the real rate decomposition, and trade recommendations with DV01-neutral ratios. DV01 is the change in value for a one basis point move in rates, and a DV01-neutral ratio sizes a trade's legs so that their DV01s offset.